**The `data/` directory of a Docker Compose tunnel**

`data/` stores the secrets of a Claude Enterprise MCP tunnel deployed with Docker Compose. It contains the TLS key and the connect token, plus the certificate authority (CA) key unless you use your own server certificate. Apply your file-permission and encryption-at-rest controls to it, and regard access to Docker as root access. Keep an encrypted backup, and renew that backup each time the tunnel install gets a new CA or token.